**`ListPlugins`, Write and Edit with synced claude.ai content in Claude Code**

The `ListPlugins` tool in Claude Code lists plugins enabled on the user's claude.ai account. It does not list plugins installed locally with `/plugin`. Claude Code 2.1.275 (September 17, 2026) improved the tool's description so that Claude knows this distinction. The same version improved the Write and Edit tools' results for files in the synced account-skills folder, where skills synced from the claude.ai account are kept: the results began stating that the change is not saved to the account and explaining how to save it.